**Q: Added autocomplete handling to my MCP server. Anything to advertise?**

You have to declare a capability. Under the Model Context Protocol (MCP) 2026-07-28 specification, any server that supports completions (autocompletion suggestions for the arguments of prompts and resource templates) MUST declare `completions` among its capabilities. The value is an empty object:

```json
{
  "capabilities": {
    "completions": {}
  }
}
```

Watch the spelling, because two similar names are involved. The capability key is the plural `completions`, while the method that clients call to fetch suggestions is `completion/complete`.